**Name precedence rule in Agent Skills clients**

The precedence rule is how an agent or development tool that supports Agent Skills settles a name collision, meaning two discovered skills whose `name` fields are the same. The rule should be deterministic, so that the same skill wins every time. Existing implementations share one universal convention: project-level skills, found relative to the working directory, override user-level skills, found relative to the home directory. A skill in `<project>/.agents/skills/` therefore takes priority over one with the same `name` in `~/.agents/skills/`.